Matt Brown, Zapier's Senior Manager of Influencer Marketing, was asked in Anthropic's customer Q&A whether Claude Cowork changes what it means to be good at the job. He answered with a prediction about his field: "The marketers who win will be the ones who know what to point the tools at, not the ones waiting for an engineer to build it for them." Brown had used Cowork to build a live influencer marketing dashboard at Zapier.